Before pointing a Claude Haiku 3 or Claude Haiku 3.5 integration at Claude Haiku 5.5, inspect the logic that branches on why a Messages API response ended. That logic reads the stop reason, and the migration calls for it to handle a pair of values that older code may lack branches for. Add a case for each of these:

```text
refusal
model_context_window_exceeded
```

These two stop reasons are the ones named for migrations from Claude Haiku 3.5 and Claude Haiku 3 to Claude Haiku 5.5.